**Q: A finding got a patch in my first Claude Security fix run and was declined in the second. I expect the old patch file to be gone now. Correct? And are my own files in that folder safe?**

Correct on both counts. On every run, the Claude Security plugin's `patch_artifacts.py` script removes any `F<n>.patch` or `F<n>.md` (`F<n>` being a finding id) that an earlier run left in `patches/` and that it did not write this time. The folder therefore always matches its index, `PATCHES.md`, and a finding that is now declined never keeps a stale, unlisted patch.

Other files in the folder are never touched.